App setup is part of the onboarding flow that leads to a first QuickBooks API call. Three tools named for apps, ending in create, read and update, appear together on one Claude marketplace listing: `Intuit_developer_app_create`, `Intuit_developer_app_read` and `Intuit_developer_app_update`. They belong to the Intuit Developer plugin, which helps developers set up an Intuit API integration from an AI-enabled development environment.